**We have a cron job that checks on a Managed Agents session every so often. It does a GET for the events, but long sessions seem to come back incomplete. What are we missing?**

Most likely pagination. Polling is a supported alternative to streaming in Claude Managed Agents (beta): a GET on the session's events path lists its events. The results are paginated, though, and you fetch the next page by adding the `page` query parameter.

```bash
HEADERS=(
  -H "Content-Type: application/json"
  -H "x-api-key: $ANTHROPIC_API_KEY"
  -H "anthropic-version: 2026-10-21"
  -H "anthropic-beta: managed-agents-2026-04-01"
)

curl https://api.anthropic.com/v1/sessions/$SESSION_ID/events \
  "${HEADERS[@]}"

# Next page
curl "https://api.anthropic.com/v1/sessions/$SESSION_ID/events?page=page_abc123" \
  "${HEADERS[@]}"
```

`page_abc123` is a placeholder value for the page to fetch.